**I'm on the Programs page in the Claude Console and there's no button for agreeing to the EFS terms. Wrong page?**

It's the right page if you're at platform.claude.com/settings/programs. Normally you click **Accept terms** on the **Enterprise Frontier Safeguards** card there. When that button is missing, click **Open Verification Portal** on the same page, then click **Accept terms** in the portal. The portal can ask you to confirm the program requirements before you accept.

On Claude Platform on AWS, sign in with the Admin role from the service page in the AWS Console first, because Console links open in whichever Anthropic organization your browser is signed in to. Enterprise Frontier Safeguards (EFS) is in beta, and accepting turns on the Compliance API for your organization.